**Q: `/mcp` in Claude Code lists my failed remote server as `retrying`. How long does that go on, and can I make it stop?**

That status can appear in an interactive Claude Code session after a remote Model Context Protocol (MCP) server drops mid-session and the first five reconnection attempts fail. `retrying` means Claude Code hasn't given up: it can continue trying for up to about a day, so waiting is a valid choice if you expect the server to come back.

To end the retries, disable the server for the project from `/mcp`. Toggling it off stops Claude Code from connecting to it but keeps its configuration, and the server stays listed in the panel, marked as disabled.